**Hand-assembled cursor fails on chat messages**

*To jump into the middle of a long chat, I made my own `after_id` out of an object ID. The Claude Compliance API said no. Is there a format I should follow?*

No format is offered for you to build. Cursors are opaque strings, so copy `first_id` or `last_id` from the previous page and never construct a cursor from object IDs. A bad `after_id` or `before_id` returns a 400 `invalid_request_error`. The chat and chat message endpoints name the parameter they could not decode:

```text
Invalid pagination cursor for 'after_id'
```

The Activity Feed echoes your value when it is neither a cursor the API issued nor a well-formed activity ID:

```text
Invalid activity_id format: 'activity_invalid123'
```